The paging audit trail required by rule 3a of the CLAUDE.md file in Anthropic's On-Call Kit supplies the raw data for a weekly count of incidents, pages and false pages. Producing that count adds no measurement cost, because every weekly handoff, described in the kit's `skills/handoff/` directory, must include it as a required section. The resulting metric is what the kit's `eval/replay.md` calls on-call health.